# How to turn on `require_loaded_settings` in the Claude apps gateway

The Claude apps gateway, configured by `gateway.yaml`, can turn away most programs other than Claude Code. The switch is `require_loaded_settings: true`, placed beside `policies` in the `managed` section. Once it is on, a model request gets a `403` unless it carries a header that Claude Code sends after loading your managed settings. A program that copies the header still gets through.

**Prerequisites.** You need at least one policy with Claude Code settings, and every gateway replica must run Claude Code v2.1.340 or later.

**Prepare developers.** Do these four things in order, before enabling the setting, so that nobody's work is disrupted:

1. Get developers onto Claude Code v2.1.340 or later.
2. Get them onto Claude Desktop v18.57950.0 or later, with its configuration served from this gateway.
3. Add `CLAUDE_CODE_GATEWAY_HINT_HEADERS: "1"` to `env` in each policy with Claude Code settings, then wait an hour for open sessions to load it. Anyone on a Claude Code version before v2.1.340 is prompted to approve the variable, and declining makes Claude Code exit.
4. Announce that `claude plugin eval` stops working.

**Enable it.**

```yaml
managed:
  require_loaded_settings: true
  policies:
    - match: {}
      cli:
        env:
          CLAUDE_CODE_GATEWAY_HINT_HEADERS: "1"
```

**Check the coverage.** Only developers who match a policy with Claude Code settings are checked. To widen the check, add a policy, and copy into it the deny rules, hooks and other settings you need from those developers' MDM or `managed-settings.json` policy. Claude Code by default ignores most keys in those local sources when the gateway delivers settings.